Keeping a teaching project simple is the reason the Claude Academy chatbot for learning MCP clients and servers holds all of its documents in memory. Users chat about those documents in natural language, and Claude reads or updates them through the MCP server's two tools. In this project, from the course "Claude with Google Cloud's Vertex AI", the in-memory set includes files such as `spec.md`, `report.txt`, `spreadsheet.xlsx` and `document.pdf`.